**`available` vs. `active`: aren't these the same thing?**

*Two of our S3 storage destinations for Enterprise Frontier Safeguards come back from the Admin API with these values, and the words sound interchangeable to me.*

They differ in whether any workspace points at the bucket. For a customer-owned Amazon S3 bucket in Enterprise Frontier Safeguards (EFS, beta), a `status.type` of `active` means at least one workspace is set to use it, and the Claude Console labels it **Active**. A `status.type` of `available` means the bucket is activated but no workspace uses it, which the Console labels **Ready**.

In your case, the `active` destination has one or more workspaces assigned, and the `available` one has passed **Test setup** but has none.